A homework-help site sends Claude a dummy message at startup so that the first student gets a quick answer. The dummy call reports that tokens were stored, yet the real question reuses none of them.

The likely fault is marker placement. In cache pre-warming, a `max_tokens: 0` Messages API request fills the prompt cache up to the `cache_control` breakpoint. With that breakpoint on the placeholder user message, the entry is keyed to the placeholder and the follow-up won't hit it. It belongs on the last block shared with the follow-up request, typically the system prompt or tool definitions. In the Python SDK, the pre-warm arguments become:

```python
system=[{
    "type": "text",
    "text": "You are a patient math tutor...",
    "cache_control": {"type": "ephemeral"},
}],
messages=[{"role": "user", "content": "warmup"}],
```